**Two requests behind one Claude tool call**

Two requests and two responses: that is what lies behind one tool call in Anthropic's example of a tool loop on the Claude Messages API. A developer who wants to understand what is sent and what comes back when Claude uses a tool can trace both exchanges one field at a time. The Claude Platform thinking example that does this tracing is titled "Reading the requests of a Messages API tool loop."